Finding and registering a domain, changing a DNS record or snapshot, and reading a build log are all tasks Claude can do for a Hostinger user from inside Claude Code. A request such as "create an A record pointing example.com to 1.2.3.4" is one example of the DNS work. These abilities, which go beyond deployment, come from the Hostinger Connector plugin.